**Q: Should I just execute whatever action Claude's computer use tool asks for, or check it first?**

Check first, and keep a record. Your application runs each action, so confirm that the request is safe and valid beforehand. This Python check rejects a `left_click` outside the display, and the logger captures each action's type, parameters and result for troubleshooting:

```python
import logging

display_width, display_height = 1024, 768


def validate_action(action_type, params):
    if action_type == "left_click" and "coordinate" in params:
        x, y = params["coordinate"]
        if not (0 <= x < display_width and 0 <= y < display_height):
            return False, "Coordinates out of bounds"
    return True, None


def log_action(action_type, params, result):
    logging.info(f"Action: {action_type}, Params: {params}, Result: {result}")
```

Call `log_action` for every action, so you have a full history when a run goes wrong.